**pdf-lib for form filling**

pdf-lib, a JavaScript library for creating and modifying PDF documents, "maintains form structure better than most alternatives", according to the pdf skill reference of the research agent in Anthropic's claude-agent-sdk-demos repository. The claim appears among the reference's performance optimization tips, under the heading on form filling. A second tip accompanies it: pre-validate form fields before processing.